**I'm writing integration tests and want my Python app's Claude calls to hit a test server instead of the real API. Do I have to edit the client code for that?**

Not necessarily. The Anthropic Python SDK offers two ways to change the base URL, meaning the address that API requests are sent to. One is the `ANTHROPIC_BASE_URL` environment variable, which suits your case: set it in the test environment and leave the client construction alone. The other is the `base_url` argument of the `Anthropic` client, for when you want the address written in code:

```python
from anthropic import Anthropic

client = Anthropic(base_url="http://my.test.server.example.com:8083")
```